Admin API keys and admin tokens are the credentials that let a program manage an organization on Claude Platform. What the program can do depends on which credential it holds. The possible jobs include managing members, invites and workspaces through the Admin API, reading activity records through the Compliance API, and reporting usage and cost through the Usage and Cost Analytics API.